**Revoke** stops a Claude for Government admin API key, the read-only credential that scripts use. In the organization admin portal, go to **Settings > Admin API keys**, find the key by the last characters in its **Key** column, click **Revoke** in its row, and click **Revoke** again in the dialog. The action takes effect immediately and can't be undone. The next request made with that key returns a 401 error.